**When streaming classifiers step in**

Streaming classifiers can intervene in a beta Claude Messages API response when they detect a possible policy violation. The response then stops for that reason, as opposed to a natural finish, a tool call or a token limit, each of which has its own label. An application detects the intervention by checking the message's `stop_reason` field, which in this case contains the following value:

```json
"stop_reason": "refusal"
```